A developer whose Claude Code CLI stops during authentication with an email mismatch error cannot connect to their organization. Another person may type one address at login and find that the SSO callback returns a different one, along with the message "Check which account you're signed in to". Both experiences can come from SCIM provisioning and SAML single sign-on sending Claude different emails. For Claude Enterprise plans and Console organizations using SCIM provisioning, this is the Google Workspace SSO/SCIM email mismatch.